Each time Mei rewrites the prompt behind her company's support-ticket summarizer, she tries three tickets by hand, reads the results and guesses whether the change helped. She would like a repeatable measurement.

What she is missing is an eval, a systematic test of a prompt. The "Prompt evaluation" module of the Claude Academy course "Claude on Google Cloud" teaches this. After an introductory lesson, it walks through a typical eval workflow, generating test datasets and running the eval. It then covers two ways of scoring results: model-based grading and code-based grading. Mei can follow the lessons in that order, building a dataset first and grading afterwards, and check her understanding with the module's quiz. The course works with Claude on Google Cloud's Vertex AI and uses Claude Haiku 4.5.